The CoDesign plugin, a design engine for AI agents offered in the Claude marketplace, accepts existing work as well as producing new designs. According to its listing, users can bring in files they already have in four formats: InDesign, Photoshop, PowerPoint and PDF. The listing states that files of these types stay editable once they are brought in.